`RequestOption` is the type that functions in the Anthropic Go SDK's `option` package return. Each one is a closure that mutates a `RequestConfig`, following the functional options pattern. An option given to `anthropic.NewClient(...)` applies to every request from that client, while an option given as a trailing argument to a method affects that one call.

```go
client := anthropic.NewClient(
	option.WithHeader("X-Some-Header", "custom_header_info"),
)

// params is an anthropic.MessageNewParams value
client.Messages.New(context.TODO(), params,
	option.WithRequestTimeout(20*time.Second),
)
```